Claude Tag helps Anthropic's CI team resolve incidents in three ways beyond feature-flag rollouts, according to Sachin Malhotra's August 18, 2026 article. It tells the team when certain sections of the Kubernetes cluster need to be drained or cordoned off. It gives instructions for scaling up infrastructure during demand surges, which is rare. Most frequently, it supplies a fix as a pull request (PR) that the on-call engineer reviews, merges and deploys. Malhotra cautioned that whether Claude should fix incidents will vary from team to team.